**Q: Behind a corporate proxy, only `ALL_PROXY` set. Claude Code plugin installs fail since the update. Ideas?**

Find out whether the proxy accepts CONNECT requests. Claude Code 2.1.325 (November 13, 2026) changed plugin marketplace downloads and plugin downloads to go through a CONNECT tunnel when `ALL_PROXY` is the only proxy set. The consequence, spelled out in the release, was that a proxy refusing CONNECT makes those downloads fail. Your setup meets the condition exactly, since `ALL_PROXY` is your only proxy setting, so a proxy that rejects CONNECT would explain both failed marketplace fetches and failed plugin installs.